Stronger campaigns, policy work, and standards-setting are what the National Domestic Workers Alliance (NDWA) could gain from seeing the patterns that workers face across the economy. Alistair Stephenson, NDWA's Chief Strategy and Impact Officer, told Anthropic that this understanding can come without compromising the privacy of any individual worker, provided the work is done safely and responsibly. The tool he saw as able to help reveal those patterns is Ask Aya, the AI support system NDWA built on Claude for domestic workers.